Reviewing a long migration, Oluwaseun is puzzled. His main model, Opus 5, never got a second opinion from the Sonnet 5.5 reviewer he configured, but a helper running on Sonnet 4.6 did.

This is how Claude Code's advisor tool treats subagents. The advisor, which is deprecated, is a second model that Claude consults during a task, and it must rank at or above the model that calls it. Subagents inherit the configured advisor, then apply the same pairing check against their own model, not the session's main model.

Opus 5 or later accepts only Fable or Opus 5 or later, so Claude Code doesn't attach Sonnet 5.5 to the main model's requests. Sonnet 4.6 accepts Fable, Opus, Sonnet or Haiku 5.5, so that subagent may still use it. To cover the main model as well, he can run `/advisor claude-opus-5-5`.